`platform_test` is an example of a claim name that workload authorization grants from a self-hosted Claude Managed Agents deployment lack, and it is used to test a Keycloak realm. The realm's client profile has a `jwt-claim-enforcer` executor that normally limits the claim `platform` to `managed_agents`. For the test, replace the executor's claim name with `platform_test` or another name that grants lack, and have the test agent call a tool. The session's deployment log must have an `answer` of `invalid_request`. Undo the change afterward.